An internal dashboard at a call-center coaching company should show which client firms have been flagged as qualifying. The developer wants to verify each flag when it's set, look it up again weeks later, and know whether anything changes in day-to-day calls.

After a user profile is marked as eligible for zero data retention (ZDR), the response to the update shows the mark in `policy_attestations`. In the Python SDK, where `profile` holds the result of `client.beta.user_profiles.update`, this displays it:

```python
print(profile.policy_attestations)
```

To read the mark later, the dashboard retrieves the user profile with the same beta header used for the update: `platform-efs-attestation-2026-11-05` in `anthropic-beta`.

Day-to-day calls have a requirement too. Once a client is marked, the company sends that client's user profile ID on each request made for them.